# Troubleshooting: read-only failures in the Claude Code sandbox after 2.1.323

Claude Code can run shell commands inside a sandbox that limits where they write. Version 2.1.323 (November 12, 2026) tightened several of its rules. Run `claude --version` to see which version is installed, then match the symptom.

**`git worktree add`, `move` or `remove` fails read-only (macOS, Linux).** The release made these three subcommands fail inside the sandbox. It did the same for commits in a worktree that the session was neither started in nor given, and the worktree being inside the project made no difference. Commit from a session that was started in that worktree or was given it.

**A folder you granted write access to is still not writable (macOS, Linux, WSL).** Check whether the granted path passes through a symlink. Version 2.1.323 made the Bash sandbox ignore write access granted through a symlink that sits in a writable folder and leads somewhere else, or to a path that is missing. Grant the real path instead.

**A `glab config` command fails read-only.** Two forms were affected inside the Bash sandbox: `glab config set` when it has neither `--global` nor `--host`, and `glab config edit --local`. Run them outside the sandbox.

**Claude Code stops at start-up.** Look at the file passed with `--settings`. The release changed start-up to stop when that file is not valid JSON and contains a `sandbox` key. A `sandbox` key that turns the sandbox off triggers the stop as well, so the fix is to correct the JSON.